**Decision guide: is a startup ready to give agents bigger work?**

These questions draw on Anthropic's article "Building AI agents for startups," dated November 3, 2025. It describes agents as AI systems that manage business processes autonomously under human oversight.

**Has the team learned from low-pressure deployments?** If not, it is too early. Anthropic says starter deployments show a team how agents work, where they struggle and how to integrate them, all without mission-critical pressure. They lay the groundwork for more ambitious applications in which accuracy matters more and oversight is harder.

**Are agents handling real work, and does the team trust them?** If both are true, the article says the startup can move to shared systems that span multiple functions and that can eventually handle the complex, high-stakes processes driving business outcomes.

**Are the signs of readiness for larger challenges present?** Anthropic describes three:

- Agents are doing real work across different parts of the business.
- Multiple people regularly use core capabilities that the team has built and refined.
- The technical team has real experience, with practical lessons from getting agents running.

**Will the next system earn more responsibility?** According to the article, modularity, visible agent decisions and human-in-the-loop design distinguish agents that are given more responsibility from agents that remain stuck on simple tasks. Because those capabilities take time and experience to build, Anthropic stresses starting small.